**When a channel session stops while you're away**

A Claude Code session driven by channel messages can go quiet if Claude needs approval and nobody is at the terminal: it waits for an answer to the permission prompt. Some channel servers can pass that prompt along so you can say yes or no from wherever you are. Keep in mind that every sender allowed to reply on such a channel gains the same approve-or-deny power. Forwarding is possible only for servers that declare the permission relay capability, part of the research preview channels feature.